# Support reply: who can turn on Claude API OpenTelemetry export, and where

Hi Tomás,

You asked whether your teams on three platforms can all export traces. OpenTelemetry export is stable on the Claude API, Claude Platform on AWS, and Claude Models on Google Cloud (Anthropic managed).

Export starts when someone adds a *destination*: your observability platform's OTLP endpoint plus the way to authenticate with it. Access works like this:

- In a Claude Console organization, adding and changing destinations requires the admin role. Developers can view them.
- On Claude Platform on AWS, sign in to the Console through the AWS Console.
- On Google Cloud, the IAM role decides. `roles/claude.admin` can open the Console and add and change destinations, and `roles/claude.user` can view them with the API.

Before your admin begins, have ready an OTLP/HTTP endpoint that accepts protobuf at an HTTPS URL on port 443, and its credentials, such as an API key. The admin opens https://platform.claude.com/settings/opentelemetry, clicks **Add destination**, completes the form (**Name** is optional), and clicks **Add destination** to save. Anthropic then sends traces of the organization's Claude Platform activity to that third-party endpoint in accordance with your provider terms and access controls, and the provider holds what it receives, outside Anthropic.

The supported models are claude-opus-5-6, claude-opus-5-5, claude-opus-5, claude-opus-4-8, claude-opus-4-7, claude-opus-4-6, claude-opus-4-5-20251101, claude-sonnet-5-6, claude-sonnet-5-5, claude-sonnet-5, claude-sonnet-4-6, claude-haiku-5-5, claude-haiku-4-5-20251001, claude-fable-5-2, claude-fable-5-1, claude-fable-5, claude-mythos-5-2, claude-mythos-5-1, claude-mythos-5, and claude-mythos-preview.

Best,
Ines